**Get Service Account Workspace Member (Claude API, beta organization endpoints)**

Get Service Account Workspace Member is an endpoint among the beta organization endpoints of the Claude API. It retrieves one service account's membership in one workspace. The method is GET, and both IDs go in the path:

```
GET /v1/organizations/workspaces/{workspace_id}/service_accounts/{service_account_id}
```

The response is the membership record for that pairing of service account and workspace. Callers authenticate with an OAuth access token that carries the `org:admin` scope, since the endpoint does not accept Admin API keys.